# `auth_required` in non-interactive MCP Inspector CLI runs

`auth_required` is the failure the MCP Inspector CLI gives when it needs interactive OAuth and cannot run it. Interactive OAuth requires a TTY (a terminal) on stdin or stderr, or the environment variable `MCP_AUTO_OPEN_ENABLED=true`. When neither condition is met, which is the normal shape of a CI job, the CLI fails fast. The alternative would be waiting up to fifteen minutes for a callback that nobody will complete. Redirecting stderr into a pipe, as in `2>&1 | tee`, still allows the login because stdin stays a TTY.